A 👀 reaction on your `@claude review` comment in a GitHub pull request can come from Code Review, Claude's pull request reviewer for Team and Enterprise organizations. The same feature leaves other traces on the pull request: review comments, the **Claude Code Review** check run, and resolved threads. The threads that a review resolves are its own earlier ones.